**Getting a Claude Code debug log when the chosen location fails**

If Claude Code doesn't produce a debug log at the expected location, it says so and suggests a remedy in the same message. The suggestion can be, for example, to start Claude Code again and give it another location for the log through `--debug-file`. Read the suggested step in full, since a new path is only one possibility. The message begins `Debug log not written to <path>`.